**Writing Risk Entries in an AI Impact Assessment: Weak and Strong Versions Compared**

The aia-generation skill, part of the ai-governance-legal plugin in Anthropic's claude-for-legal repository, drafts AI impact assessments (AIAs). An AIA documents what an AI system does, who is affected when it is wrong, and whether it is okay to deploy. For the risk table, the skill borrows its standard from the PIA skill: each risk must be "specific and tied to the design." Three labels fail that standard, each for a different reason.

| Weak entry | The skill's objection | What its illustrative rewrite says |
|---|---|---|
| "AI hallucination" | It applies to every LLM and says nothing | The model may generate plausible but incorrect legal citations, and support agents have no current verification step before sending to customers |
| "Bias" | Too vague | A résumé scoring model was trained on historical hires, so if that cohort was demographically homogeneous, underrepresented candidates may be systematically scored lower |
| "Vendor risk" | Circular | A vendor's terms permit training on API inputs by default, so customer support messages may be used to train the model unless the opt-out is confirmed in the agreement |

Each rewrite points to something in the deployment itself. The first identifies a missing check in a workflow. The second traces the harm to the training data and names the people who would bear it. The third locates the exposure in a contract term and states the condition that would remove it. All three are examples of drafting that the skill supplies, not findings about a system under review.

The skill also addresses quantity. It tells Claude to aim for 2-5 real risks instead of 12 padded ones.